**Minimum permissions for a custom GitHub App used with Claude Code Action**

A custom GitHub App created manually for the Claude Code Action, the action that brings Claude Code to GitHub pull requests and issues, must be given a minimum set of repository permissions:

- Contents: Read & Write
- Issues: Read & Write
- Pull requests: Read & Write

Under account permissions, none are required. These minimums come from the action's setup guide, `docs/setup.md` in anthropics/claude-code-action, and they are chosen while the app is being created on GitHub.